**I'm new to this. My session got bumped from auto to default after I tried another model. What are the steps to get auto mode back?**

There are two steps, and the order matters. A Claude Agent SDK session falls back from `auto` (the permission mode where a classifier model reviews actions) to `default` when you switch it to a model that auto mode doesn't support, on Claude Code v2.1.299 or later. To return:

1. Switch the session to a model that auto mode supports.
2. Call `set_permission_mode("auto")` or `setPermissionMode("auto")`.

Doing the second step first fails with `Cannot set permission mode to auto: auto mode unavailable for this model`, because the unsupported model is still active. Doing only the first step leaves the session in `default` mode.